Kenji's Claude Code plugin looks up tickets through an MCP server. He wants repeatable answers in tests and had started writing a fake server of his own.

Claude Code plugin evals (`claude plugin eval`) provide mock files for this. A `<tool>.md` file under `mocks/<server>/` answers one mocked MCP tool, and its body is the tool result. Two substitutions work in the body: `{{input.<field>}}` inserts a field from the call's input, and `{{file:fixtures/<name>}}` inserts a fixture file. His `mocks/tracker/get_ticket.md` could read:

```markdown
Ticket {{input.id}}
{{file:fixtures/ticket.json}}
```

One of his cases needs a closed ticket instead. A case's own `mocks/` directory uses the same layout and overrides the suite's mocks file by file. He adds only `mocks/tracker/get_ticket.md` inside that case, and the suite's mocks still answer the server's other tools.